Two developers end up at the same place. The first has chosen to call the Claude Messages API without an SDK. The second has tool-calling code that misbehaves and wants to check what it transmits. For both, the thing to inspect is the set of request and response bodies in the tool loop, the two-request exchange in which Claude calls a tool and then receives its result.